**Service accounts through an SDK, cost reports through curl**

An admin tool that managed service accounts and also pulled cost reports needed two approaches as of August 26, 2026. Usage and cost reports were reachable only with curl, as were the Claude Enterprise analytics and user-management endpoints. Service accounts, API keys, rate limits, invites, members, workspaces and their members, organization info, customer-managed encryption keys, and workload identity federation issuers and rules were all handled by the Admin API support added that day to the Claude SDKs and the `ant` CLI.